Two engineers at a video-game marketplace agree that Claude should write listing blurbs and that the cost should land on the company's existing AWS bill. They disagree about who would be running the service, and each is sure of the answer.

Both can be right, because Claude is available on AWS through two offerings, each of which lets a team keep the account and billing it already has:

- **Amazon Bedrock** is operated by AWS, inside the AWS security boundary.
- **Claude Platform on AWS** is operated by Anthropic and billed through AWS Marketplace.

The operator is the point to settle first. If the engineers want AWS to run the service within its own security boundary, they choose Amazon Bedrock. If they want Anthropic to operate it while charges flow through AWS Marketplace, they choose Claude Platform on AWS.